**Q: Ruby MCP tutorial client says `Failed to spawn server process`. Fix?**

Make sure that the command needed to run your server is available on your machine. In the Ruby client from the Model Context Protocol (MCP) "Build an MCP client" tutorial, this error points to the `ruby`, `python3` or `node` command.

The client supports Ruby, Python and Node.js servers, and it works out the type from the script's file extension. Check `ruby` for a `.rb` server, `python3` for a `.py` server, and `node` for a `.js` server. This message differs from `Server process has exited` and `Failed to write to server process`, which call for checking the server path and running the server command directly.